**What SDK-side rendering gains and gives up in Zoom Video SDK apps**

Three lines of code to subscribe, hardware-accelerated rendering, no artifacts and no CPU-intensive YUV conversion are what a Windows app gains by letting the Zoom Video SDK draw video for it, according to the partner-built Zoom plugin in Anthropic's knowledge-work-plugins GitHub repository. Window resizing and aspect ratio are handled by the SDK as well. The cost is that raw frames stay out of reach, so custom effects cannot be applied and video cannot be processed for AI/ML. The rendering path with this trade-off is the Canvas API.